A ski-resort concierge app has a tool that returns both a temperature and a webcam photo of the slope. Its developer has been discarding the photo because he assumed a tool could hand Claude only words.

On the Claude API, the `content` list of a `tool_result` block (the reply to Claude's tool call) can combine text with images or documents. The reading and the base64 JPEG travel together:

```json
{
  "type": "tool_result",
  "tool_use_id": "toolu_01A09q90qw90lq917835lq9",
  "content": [
    {"type": "text", "text": "15 degrees"},
    {"type": "image", "source": {"type": "base64", "media_type": "image/jpeg", "data": "/9j/4AAQSkZJRg..."}}
  ]
}
```

If the tool produces a plain-text report instead of a picture, a document block can sit beside the text in the same list:

```json
{"type": "document", "source": {"type": "text", "media_type": "text/plain", "data": "15 degrees"}}
```